Ten times the earlier volume of qualitative research, or more, from an unchanged small team is one result claimed in a Claude customer case study. A related result concerns staff time: data scientists who once categorized ("coded") each response themselves moved to spot checks as confidence in Claude's tagging grew, and the hours saved went to deeper analysis. The organization reporting both changes is the community lender Pacific Community Ventures.